The down-left re-probe is Step 4 of an eval-driven cost-reduction search for a Claude-powered app, and it follows the prompt climb (the rounds of prompt tuning on a fixed model). It tests one cell of the model × effort grid, where a cell is a pairing of a model tier with an effort level. The cell can be chosen in either of two ways: the same model at one effort notch lower, or the next model tier down at the effort that just passed.